Viktor, a staff engineer, owns the document of translation rules for his company's port. He needs to edit it himself, yet he doesn't want worker agents rewriting it mid-run. He looks for a setting that locks the file and finds none.

The omission in the Claude Code Migration Kit's `settings.json` is deliberate. There is no deny rule for editing the rulebook, `RULEBOOK.md`, because permission rules can't express "read-only for loop agents, writable for the human." The kit enforces the rule in two other ways. The first is prompt contract: every kit prompt queues amendments instead of applying them. The second is review: a diff touching `RULEBOOK.md` inside a batch is an automatic finding.

Viktor therefore stays free to edit the rulebook, agents' proposed amendments wait in a queue, and review flags any batch diff that touches the file.